Launch day is close for an Anthropic-hosted agent that compiles parts lists for a model-railway shop. The developer configured it quickly weeks ago and now wants a second look at its settings for safety, provided the review changes nothing.

The agent runs on Claude Managed Agents (beta), Anthropic's hosted surface for server-managed stateful agents. The `claude-api` skill, an Agent Skill that gives Claude reference material for that surface, includes a security guide check. It compares an agent's settings against the "Secure your Managed Agents deployment" guide. Because the check is read-only, the agent's configuration stays as it is.

The subcommand belongs to the skill bundled with Claude Code, so that is where he runs it:

```text
/claude-api managed-agents-secure
```